**Is `max_retries=10` enough to protect an hour-long background tool from an API outage?**

Not for a long outage. Anthropic's async tool loop tutorial for the Claude Messages API creates its Python client like this, up from the SDK default of 2 retries:

```python
client = anthropic.Anthropic(max_retries=10)
```

Those 10 retries usually take under a minute, though they take longer if the API says how long to wait. When the last retry also fails, or the error is one the SDK doesn't retry, the loop ends and the program's cleanup stops the work still running.

For work that has to survive beyond that, add your own handling. Catch overload and connection errors, then send the request again while calls are running. Put a delay between attempts and a limit on the retrying.